A warehouse dashboard shows an agent's progress on a stock recount. The developer adapted the first example in the hosted Session event stream guide, and the display goes quiet whenever the agent waits on a tool call.

That example closes the stream at any pause. On a self-hosted Claude Managed Agents server, start from a loop that keeps reading when `session.status_idle` has `stop_reason.type` equal to `requires_action`, meaning the session paused for a tool call. This Python SDK loop reads `stream`, opened with `client.beta.sessions.events.stream(session_id)` before the message is sent:

```python
for event in stream:
    match event.type:
        case "agent.message":
            for block in event.content:
                if block.type == "text":
                    print(block.text, end="")
        case "session.error":
            error_message = event.error.message if event.error else "unknown"
            print(f"\n[Error: {error_message}]")
        case "session.status_idle":
            if event.stop_reason.type != "requires_action":
                break
        case "session.status_terminated":
            break
```

Your code must still answer custom tool calls and confirmation requests. The loop doesn't reconnect, and the server can close a stream after 10 minutes with no events.